Org-wide visibility through the compliance API, retention policies, role-based scoping and an org-level toggle are the means by which admins govern the live web pages that sessions publish inside an organization. The toggle and the scoping manage access. Anthropic listed these admin controls on June 18, 2026 for artifacts in Claude Code.